**Q: The portal says it copies ZDR to our new staff org. We're covered as of now, right?**

I was about to run a few test prompts and add our customer-managed key.

**A:** Hold off on both. The message doesn't mean Legacy zero data retention (Legacy ZDR) is already on in the internal organization you created for Enterprise Frontier Safeguards (EFS, in beta). Requests sent from that organization before it turns on are retained, though your other organizations aren't affected.

The key is a separate problem. Until Legacy ZDR is on, three actions stop the copy: setting up EFS there, setting up a customer-managed key there, and turning off Anthropic Human Review.